**Who enforces each browser safeguard**

Checking every request the browser makes, blocking traffic at the container's network, and running the browser host in a dedicated container or VM are jobs for your driver and deployment. No option passed to the SDK takes care of them. Options you pass do cover the remaining safeguards: supply a URL policy, a policy confining uploads and downloads, and a `confirm` approval callable, and the SDK runs them for you. This three-and-three division of responsibility describes the browser toolset, in beta for Claude in the Python and TypeScript SDKs.